**Memo to an engineering lead: what you sign, and what you can see later**

Your team plans to run `/claude-api hillclimb` on its Claude-powered app. The workflow edits the codebase in rounds and rescores each edit on a fixed eval. This memo covers your involvement.

**Before anything changes.** You receive a plan, and no file is touched until it has an unambiguous yes. Expect a two-column table that separates what "will change" from what it "won't touch", a decision on whether the loop applies edits itself or waits for approval of each one, and a few sentences describing how rounds will be conducted. Read the table closely. Agreement at this point is the basis for letting the loop work without constant supervision.

**While it runs.** Progress is stored on disk instead of living in one conversation. The work takes several rounds and may take several sessions, so a closed terminal or a crash should not erase it, and you can review what was tried at any time.

**About your current eval output.** The results directory and file layout from your previous eval are retained. Confirm one thing with the team: for every case, a run has to capture the full transcript, `model`, `usage` and grade dict, all originating in the same model call.

**What to read.** When the default layout is in use, two prose files suit a reader who skips the raw data. `metrics.md` is a markdown rubric in free text that defines each metric, and the full viewer displays it. `narrative.md` is the model's running summary, refreshed after each round and finalized at the close of the loop.